**Q: Who ran the "Ship your first Managed Agent" session at Anthropic's developer conference, and when was it?**

Gagan Bhat of Anthropic led it. "Ship your first Managed Agent" was a workshop at Code w/ Claude 2026 San Francisco, which is Anthropic's developer conference, and it took place in San Francisco, USA, on May 7, 2026. The slot ran 45 minutes, from 11:00AM to 11:45AM. Its subject was building and shipping a working incident-investigator agent on Anthropic's Managed Agents platform.